**Allowing every header with an asterisk isn't enough**

To save time, Yuki set `Access-Control-Allow-Headers: *` on her nonprofit's donor-records MCP server. Fundraisers using Claude for Outlook on Amazon Bedrock sign in, and their requests then fail.

Per the Fetch specification, the `*` wildcard doesn't cover `Authorization`, so a server that receives it must list it explicitly. An MCP server used as a connector in the Claude for M365 add-ins on third-party platforms must list in `Access-Control-Allow-Headers` each request header that applies to it:

- `content-type` and `mcp-protocol-version`: always sent.
- `mcp-session-id`: sent after the server returns a session ID.
- `authorization`: sent after an OAuth sign-in, or when set in `headers`.
- Each name in the entry's `headers`: always sent.

Yuki's server uses sessions and sign-in, with no custom `headers`:

```
Access-Control-Allow-Headers: content-type, mcp-protocol-version, mcp-session-id, authorization
```